# Checklist: preparing Amazon Bedrock accounts before accepting the ZDR terms

This checklist is for a company that serves Claude to its own customers ("end customers") through Amazon Bedrock and wants to give the eligible ones zero data retention (ZDR). It covers the models named in the company's Platform Zero Data Retention terms.

1. **Get Anthropic's eligibility list from the Claude API once the terms are accepted.** The list requests work only on the Claude API, so send them from your Claude API organization, or ask your account team for the file and its version ID. Fetch each version once, not once per end customer. An organization gets five downloads a minute; past that, a 429 error means waiting 60 seconds.
2. **Form two groups.** Eligible end customers get ZDR, and the others get 30-day retention, with the two streams kept apart.
3. **Give each group its own AWS account** and send the account IDs to your Anthropic account team. (The Google-managed Claude Models on Google Cloud use projects instead, and Microsoft Foundry uses Azure subscriptions.)
4. **Move ineligible end customers before accepting.** ZDR can cover a whole AWS account and can start at any time after acceptance. If you have already accepted, move them right away. A model for which Anthropic gave you a later date can have its traffic moved by that date instead.
5. **Contact the account team before accepting.** They might have to set up access first.
6. **After accepting, check for an AWS opt-in.** Bedrock might require one.
7. **Wait for confirmation.** Until the account team says ZDR is on for Bedrock, don't rely on it, and don't send eligible traffic there.